**One-shot tool use on the Claude API and its built-in assumption**

A one-shot tool-use program sends one request, runs the one tool that Claude asks for, and makes one follow-up request carrying the result. That design assumes the model calls the tool exactly once. Real tasks often break the assumption: `claude-opus-5-6` might create a calendar event, read the confirmation, and then want to create another event. The fix is an agentic loop, which keeps running tools and feeding their results back until the response's `stop_reason` is no longer `"tool_use"`.